**Q: Before I start building an eval for our Claude app, what choices should I be ready to make? I'd like to talk them over with my team first.**

Four key decisions are worth preparing:

- **Grader type:** how each output gets scored.
- **Input source:** where the example inputs come from.
- **What "good" means:** the standard that an output has to meet.
- **Guardrails:** which ones matter for your app.

An eval runs your app against a set of inputs and grades each output, and these choices shape it. If you use the `claude-api` skill's `/claude-api build-eval` command, Claude asks about them as multiple-choice questions, with its own pick listed first and labelled "(Recommended)". You can accept the default or override it.